**Q: I'm nervous that speeding up our Claude app will quietly make the answers worse. What does `/claude-api latency-optimize` do if I don't say anything about quality?**

Its default quality setting is "No drop". Under that setting the workflow tests every change that fits, then keeps only the ones that score at least as well as today's setup on your project's eval, the test suite that scores your application's answers.

The comparison allows for normal run-to-run noise, since eval scores vary somewhat between runs. A faster change that scores lower beyond that noise is not kept. If you want such changes kept for your consideration, choose the other setting, "Allow a quality drop". "No drop" depends on having an eval: without one, the quality question is skipped and results are labeled "quality not checked".